**Getting sources to check specific facts in Claude**

Precise details like statistics, dates and quotes are where fabrication by generative AI concentrates, so having sources to compare them against is useful. A tool with citations enabled supplies those sources, and the user can then check the returned facts. The example that Claude Academy's AI Capabilities and Limitations course gives for this kind of tool is Research mode in Claude.